**Q: After registering our Google Cloud bucket with Anthropic, the team changed its mind about the region. No workspace is attached yet. How do I edit the setting?**

Delete the record and register again. In Enterprise Frontier Safeguards (beta), registering a bucket for customer-owned storage through the Admin API creates an External Storage, Anthropic's record of the bucket, which the Claude Console calls a storage destination. To change a field in its `provider_config` before any workspace uses the bucket, you delete that External Storage and then register the bucket again with the values you want.

This applies to `region` as well as to `project_number` and `bucket_name`. For the region, choose a single supported one from the **Connect storage** dialog in the Claude Console. Use the `id` returned by the new registration in the later setup steps.